Four folders starting with `review-` appear in the access policy for a bucket held by an agricultural supplier, whose Claude-based crop-advice assistant uses Enterprise Frontier Safeguards (EFS). The supplier's developer needs to know which ones Anthropic writes and whether replies the supplier stores could be altered.

The CloudFormation template for the customer-held Amazon S3 bucket gives this work to the review role, `anthropic-efs-${RoleDigest}-review`:

| Prefix | What Anthropic does through the role |
|---|---|
| `review-cases/` | Writes, reads and lists review cases |
| `review-summaries/` | Writes summaries |
| `review-notices/` | Writes notices |
| `review-responses/` | Reads and lists the customer's responses |

A separate removal session can list and permanently delete cases, summaries and notices. The supplier's responses are out of reach for changes: the role cannot write, modify or delete them. It also cannot read a transcript.